**Q: I'm wiring our authorization server to Claude Tag. A colleague who runs our gateway says the `typ` header is always `JWT`, so can I require that?**

Your colleague is right about the gateway, but the rule differs for you. The `typ` header states the token type of the identity token that Claude Tag sends through Federated agent access. A gateway, AWS, and Google Cloud receive `JWT`. An authorization server receives either `oauth-wag+jwt` or `JWT`, depending on your organization, so configure the server to accept both values. If it required `JWT` alone, it would turn away tokens typed `oauth-wag+jwt`, and requiring only `oauth-wag+jwt` has the opposite problem.